A subtitle cleanup service runs in two places: directly on a platform that Anthropic operates, and through a partner's platform. One deployment calls Claude Sonnet 4.5, another job calls Claude Opus 4.5, and the maintainer wants to know what needs moving.

On Anthropic-operated platforms, Claude Sonnet 4.5 is retired, and all requests to a retired model fail. Claude Opus 4.5 is deprecated on those same platforms. Partner-operated platforms set their own retirement schedules, so the partner deployment has to be checked separately.

Swapping model IDs may not be enough. The recommended replacements for Claude Opus 4.5 and Claude Sonnet 4.5 don't accept a prefill, which is developer-written text in an `assistant` message placed last in `messages`. If the service starts Claude's reply that way, the migration also removes that message, ends `messages` with a `user` message, and uses an alternative such as a system prompt instruction.